**Q: What's the first API call when provisioning a Zoom user and scheduling a meeting for them?**

Creating the user comes first. In the user-and-meeting creation flow from the Zoom plugin for Claude (in the anthropics/knowledge-work-plugins repository), step 1 calls `POST /users`, whose full address is `https://api.zoom.us/v2/users`.

The request carries an `action` value that sets how the user is created. The guide lists four choices:

```
action: "create" | "autoCreate" | "custCreate" | "ssoCreate"
```

According to the guide's flow, this step returns `user_id` and `status`. The later steps address the same user through a `{userId}` path segment: the flow can check activation with `GET /users/{userId}`, and it schedules the meeting with `POST /users/{userId}/meetings`.